# Decision guide: should you fork this thread in Claude Tag, and where to?

Claude Tag (Claude in Slack) offers the `!fork` command for carrying a thread's conversation into a new thread. Three questions settle whether and how to use it.

## Has the discussion outgrown its thread?

That is the situation `!fork` serves. Typical cases are a side question worth a separate thread, a request that a different team should take over, and a bug report whose proper home is the owning team's channel.

## Can this thread be forked at all?

Only if it is in a public channel. Claude won't fork a thread from a private channel, a DM, or a group DM, since doing so would bring the conversation before a different audience.

## Where should the new thread start?

**In the same channel.** For a side question among the same people, leave the channel out:

```text
@Claude !fork <prompt>
```

**In another channel.** For a handoff to another team, name that team's channel. It must be public, with both you and Claude as members:

```text
@Claude !fork #channel <prompt>
```

**In another workspace.** On Slack Enterprise Grid, the answer depends on the kind of channel:

| Destination on Enterprise Grid | Works with `!fork`? |
| :- | :- |
| Public channel in another workspace of your grid, where that workspace is paired to the same Claude organization | Yes |
| Channel shared across workspaces | No |

Whichever form you choose, send it from inside a thread that Claude is part of, and include a prompt.